Femi works at a company whose IT team manages Claude Code for everyone. He added a package mirror's host to his repository's sandbox settings, yet Claude's shell commands still could not reach it.

He put the entry in `.claude/settings.local.json`, which is the right file for Bash sandboxing settings meant for one project. Bash sandboxing is the Claude Code feature that limits where Claude's shell commands write files and which hosts they connect to. Claude Code can ignore entries in this file, though. Two cases are when managed settings set `allowManagedDomainsOnly` to `true`, and when they set `allowUnsandboxedCommands` to `false`. If a project-level sandbox entry seems to have no effect, Femi should find out whether his company's managed settings include either value, since that can explain why his local entry is skipped.